Ownership rings, referral loops and patterns that span several detectors are the kinds of novel leads that Anthropic's Claude for Healthcare fraud-detection skill can raise for investigators. Such leads go through adversarial verification, and they are generated alongside written narratives about the providers. Both come from the last step before the dashboard, referral packets and xlsx files are produced, the stage named Synthesize. They remain indicators for a human to investigate.